**Scripts that report often can mean more model requests**

A script that produces output many times can lead to many model requests in Claude Managed Agents (beta), since the agent may read each piece of output in a fresh request. Every one of those requests also carries two extra tool definitions in its input tokens, for the server-provided tool that launches scripts and the one that waits. Both costs come from async tools, the session feature in which the agent makes tool calls from its own scripts and continues working meanwhile. It is turned on at session creation with `async_tools` set to `{"type": "enabled"}`.